"Show how you worked it out" is a button in a homework helper for high-school algebra. With Claude Haiku 5.5 behind it, the final answers arrive, but the panel that should explain the reasoning stays blank. The developer starts to suspect that the model is not reasoning at all.

The blank panel comes from a default. Adaptive thinking is on by default for Claude Haiku 5.5, but the thinking text is omitted from responses by default. An empty panel is therefore no sign that thinking is switched off.

To get something to show, the developer sets `display: "summarized"` on the request. Claude Haiku 5.5 then returns summaries of its thinking, which the app can place in the panel. These are summaries, so the label on the button should promise an overview of the reasoning. Requests that need only the answer can keep the default.